**Q: 61% cheaper at the same quality after moving off Opus. What's the catch?**

Quality held only narrowly. On September 6, 2026, the Claude API skill's `hillclimb` search ran on tau2-bench retail with caching on, scored on 57 held-out tasks. It started at Claude Opus 5 with default effort ($0.142 USD per task, 76.0% passed) and ended at Claude Sonnet 5 with `low` effort plus one cost-neutral prompt edit ($0.055 USD, 74.3%). That is a 61% cut. The confirmed score, from three fresh runs, stayed inside the 2-point band set beforehand by just 0.14 of a task. It also fell below the 43-of-57 floor (75.4%) that the search had registered for its verdicts. The final configuration's five runs spanned 42 to 46 passes, wider than the start's 43 to 44. Both are earlier models.